A user who wants Claude for Outlook (Claude for M365) to build or rebuild a style guide from sent mail has two starting points. Setup offers it when Claude can already reach the mailbox. Otherwise, or for a later refresh, Settings provides a control that describes what will be read and waits for confirmation each time before reading. That control sits under Writing style, exists wherever the add-in has a per-user key for marking the guide, and is labelled "Learn my writing style".